The Zoom plugin is a partner-built Claude plugin for planning, building and debugging Zoom integrations, kept at `partner-built/zoom-plugin` in Anthropic's knowledge-work-plugins GitHub repository. Its `meeting-sdk` skill contains a webinars reference, `skills/meeting-sdk/references/webinars.md`, titled "Meeting SDK - Webinars". That guide states that the Zoom Meeting SDK can join webinars, not just meetings, and it goes through the features and considerations that are specific to webinars.